"Where do I sign up?" asks a new developer at a company that makes inventory software for bakeries. She has read that Claude agents can run on a team's own server, and she wants to try that for a recurring flour-stock check.

The product is self-hosted Claude Managed Agents, and access to it comes by request: the company contacts its Anthropic account team and asks for it.

She may not need a new request, though. If she belongs to a Claude Console organization that already has access, she signs in to the Claude Console at https://platform.claude.com and switches to that organization. Asking colleagues which organization the company uses is worth doing before anyone writes to the account team. With access in place, the stock check can become a scheduled deployment, which starts an agent at set times.